`mcp-review@anthropic.com` is where a developer writes to use `custom_connection` for a Claude connector. With that authentication type, Claude shows customers a form in which they enter their own OAuth client at connection time. The email should state three things: which fields the form needs, whether each field is required, and the page that each field should link to.